The `read:compliance_user_data` scope does two jobs for a Compliance Access Key, the key type that primary owners and organization owners create in claude.ai for Anthropic's Compliance API. First, it retrieves claude.ai chats, files, and projects. Second, it lists the sessions that users run in Claude apps and agents, such as Cowork and Claude Code, and retrieves the transcripts of those sessions.